**Q: Code review question. Our message builder for Claude's async tools validates each message separately, checking that tool results lead. Is that check sufficient?**

It misses one case. The Claude Messages API merges consecutive `user` messages, so a per-message check sees less than the API does. When a late result (a `tool_result` for an async call that was first answered with a running result) opens its message, content in the `user` message directly before it still counts as coming before that result. The request then fails with a 400 `invalid_request_error` containing `` `tool_result` blocks must come before other content ``.

Extend the validator so that it treats back-to-back `user` messages as one sequence of blocks and flags any text or image ahead of a late result. Content caught in the preceding message can be moved after the results or dropped.